After inheriting a project from a departed colleague, a freelance integration consultant faces a Postman account full of collections she has never seen. She wants to survey them, fix a few, discard the stale ones and start a fresh one for her client.

The Postman connector for Claude includes five tools for Postman collections, and they line up with her list of jobs:

- getAllCollections, for the survey
- getCollection, for a closer look at one
- updateCollection, for the fixes
- deleteCollection, for the stale ones
- createCollection, for the new one

Collections are one of the areas that the connector's Claude marketplace listing names when it says Postman's MCP server lets users prompt AI to automate work. The consultant adds the connector with the "Add to Claude" button on that listing.